**Q: How do I block one particular agent in Claude Code? And can I limit the built-in tools when I'm working interactively?**

Both became possible in Claude Code 2.1.0. To disable a specific agent, use this syntax, with the agent's name in place of `AgentName`:

```
Task(AgentName)
```

It works in the permissions of your settings.json file or with the `--disallowedTools` CLI flag. For built-in tools, the same release added support for the `--tools` flag in interactive mode, which restricts which built-in tools Claude can use during an interactive session.